# Design note: what users can still delete when Claude Desktop on 3P is set to keep their sessions

An administrator of Claude Desktop on third-party (3P) can keep some users' idle sessions, for example under a legal hold, by changing the session retention keys for chats, tasks and Code sessions. Those keys govern the app's automatic deletion of idle sessions. Deletions that users start themselves continue, and a plan to preserve sessions has to account for them.

**Direct deletion.** Users can delete their own sessions, for example from the sidebar.

**The Storage window.** This window reports Claude's disk use and lets users free space that their own sessions take on the device. Pinned sessions are the exception. Users can delete inactive chats and tasks there, and none of the window's deletions can be undone.

**Code session worktrees.** In the same window, a user selects Code sessions from a list, and the app removes their Git worktrees, including files that Git ignores. Uncommitted changes are lost after the user confirms. The sessions and their conversations remain, so the loss is in working files. Worktrees of running or open sessions, and those that the app can't safely remove, aren't listed.

**No key hides the window.** Administrators have no configuration key that hides **Storage**. The **Low disk space** notice can't be hidden with a key either. It appears when the disk holding the application-data directory has less than 10 GB free, and clicking **Manage storage** in it takes the user to the **Storage** window.